**Code review question: a teammate renders a 400 page directly on the callback URL when validation fails. Acceptable for Claude sign-in?**

*He also tests for `error` first, to exit early.*

Change both. For Sign in with Claude, which is in beta, every callback gets three checks in a fixed sequence: `state` first, `iss` second, `error` last. A missing `state` or `iss` counts the same as a wrong one, and the handler stops. It should then redirect to an error page, because rendering in place leaves the authorization code in the address bar. In Python, where `stored` holds the values saved when the sign-in began and `params` holds the callback's query parameters:

```python
if not secrets.compare_digest(
    params.get("state", "").encode(), stored["state"].encode()
):
    raise ValueError("state does not match")  # redirect to your error page
if params.get("iss") != "https://identity.anthropic.com/users":
    raise ValueError("iss does not match")  # redirect to your error page
if "error" in params:  # for example access_denied
    raise PermissionError(params["error"])
```